**Claude listed my file in its search results, then failed with "mime type '...' is not allowed." If it can find the file, shouldn't it be able to open it?**

Finding and reading are separate. Claude's Microsoft 365 connector returns files of any format in search results because they're ordinary files in your SharePoint and OneDrive libraries, but it can only read certain formats. The "mime type '...' is not allowed" error appears when Claude tries to open a file whose format isn't supported. The readable formats are Word, Excel, and PowerPoint (including .doc, .xls, and .ppt), PDF, and the plain-text types .txt, .md, .csv, .tsv, .json, .xml, .html, .htm, and .log. A file in any other format can't be read through the connector.